**Briefing: the Anthropic and Andela webinar on Claude connectors**

**Event.** Anthropic and its partner Andela scheduled a live webinar called "Connectors: put Claude to work in the tools you use every day." It was set for December 18, 2026, from 10:00 to 11:00 AM PT. The session was planned to run 60 minutes, with live Q&A to follow.

**Speakers.** The featured speakers were listed as Cory Hymel, Head of Research at Andela, and Ethan Abrams, of Customer Success at Anthropic.

**Subject.** The session covers connecting Claude to the email, calendar, files and chat that people already use. Connectors are the links that make this possible: they bring context from those tools into Claude, and they let Claude take action.

**Audience.** Anthropic's invitation described the intended attendee in one sentence: "If you copy and paste into Claude to give it context, this session is for you."

**Demonstrations.** Live demos on everyday work were part of the plan. Two were named in advance: finding the emails still waiting on the user's reply, and turning a daily spreadsheet into a report. Anthropic stated that all of the demo data is fictional.

**Follow-up.** Attendees were to leave with a first task to try that week. It took the form of a one-week challenge, in which each person would put a connector to work on a task of their own.